**System message rejected while a tool call is waiting**

*My Managed Agents session went idle with stop reason `requires_action`. I sent a `system.message` and the API refused it. Pairing it with a `user.message` failed too. The model supports it, and I have no async tools. What's wrong?*

The pending tool call is the cause. In Claude Managed Agents (beta), while a session is idle with `requires_action`, a `system.message` must trail a tool result event in the same request. Sent alone or with a `user.message`, it is rejected until you resolve the pending tool events.

Two approaches work. Put the tool result event first in the request's `events` list and the `system.message` after it, or resolve the pending tool events and then send the system message.

Sessions with async tools have an exception: in this state they can accept a `user.message` followed by a `system.message`.